A sales tool written in Python extracts a lead's name from inbound messages, and it parses whatever text Claude returns without checking first. Structured outputs on the Claude API, set through `output_config`, constrain the reply to a JSON schema, but the output might not match unless `stop_reason` is `end_turn`. The fix is to gate parsing on that value, take the last `text` block, and treat everything else as unusable.

```python
client = anthropic.Anthropic()

response = client.messages.create(
    model="claude-opus-5-6",
    max_tokens=1024,
    messages=[
        {
            "role": "user",
            "content": "Extract the name: John Smith wants a demo.",
        }
    ],
    output_config={
        "format": {
            "type": "json_schema",
            "schema": {
                "type": "object",
                "properties": {"name": {"type": "string"}},
                "required": ["name"],
                "additionalProperties": False,
            },
        }
    },
)

if response.stop_reason == "end_turn":
    texts = [block.text for block in response.content if block.type == "text"]
    print(json.loads(texts[-1])["name"])
else:
    print(f"No usable output: {response.stop_reason}")
```

The `else` branch also covers `schema_enforcement_failed`, which models later than Claude 5.5 can return for a schema mismatch.